Health visualizations in Claude for Android are native Android charts that appear directly in the conversation. Bar charts compare activity across days or weeks. Line charts track trends over time, such as pace, heart rate, or weight. Progress indicators show goals and milestones. Tapping an element of a chart reveals more detail about that data point. The charts draw on Health Connect data, a beta feature for Pro, Max, and Ultra plans that requires Android 14 or later and is limited to US users.